`model`, when sent as an object in a Claude Managed Agents agent update (`POST /v1/agents/{id}`), overwrites the fields of the stored object. Only `effort`, the effort level, is exempt. That matters for `inference_geo`, the setting that pins which geography (`"us"` or `"global"`) serves the agent's model requests: a `model` object without it clears the pin. An update that sets effort and retains a pin of `"us"` states both:

```json
{"model": {"id": "claude-opus-5-6", "effort": "high", "inference_geo": "us"}}
```